Session reuse in Claude Managed Agents (beta) applies once an outcome, a goal sent as `user.define_outcome` and scored against a rubric, has ended as `satisfied`, `max_iterations_reached`, `failed` or `interrupted`. From that point the client has two options in the same session: continue conversationally with `user.message`, or define a new outcome. The session retains its history across chained outcomes, so the earlier work is still part of the record when the later goal starts.